ZDR, short for zero data retention, is an arrangement that you can request on Claude Models on Google Cloud (Anthropic managed). An organization that has it doesn't meet the requirements for enabling HIPAA readiness in the Claude Console. In that case, set up a separate organization in another Google Cloud project and enable HIPAA readiness there, which is permanent. The separate organization also needs active negotiated pricing with Anthropic.